Why would agents that have workflows suddenly fail to start sessions on a self-hosted Claude Managed Agents server? One cause is that dynamic workflows were turned off. Agents are allowed to start workflow runs by default, and disabling that permission also keeps every agent with workflows from starting a session, so the side effect needs thought before the change is made. The key to inspect is `workflows.enabled` (environment variable `CMA_WORKFLOWS__ENABLED`). `false` produces this behavior, and `true` is the default.